The `data-context-extractor` example file, `references/example-output.md` in the `data` plugin of anthropics/knowledge-work-plugins, closes by listing eight elements that its generated data-analyst skill demonstrates:

1. Complete frontmatter with a triggering description
2. Dialect-specific SQL notes
3. Clear entity disambiguation
4. A terminology glossary
5. Standard filters as copy-paste SQL
6. Metric definitions with formulas
7. Navigation to reference files
8. Real, runnable query examples

The skill being described was written for ShopCo, a fictional e-commerce company on Snowflake.